**Speech-to-text on captured audio: the Zoom plugin's Linux transcription pattern**

Anthropic's knowledge-work-plugins repository on GitHub includes a partner-built Zoom plugin, a Claude plugin for planning, building and debugging Zoom integrations. Its Video SDK skill contains a short Linux example on transcription, stored at `partner-built/zoom-plugin/skills/video-sdk/linux/examples/transcription.md`. The example outlines a pattern that it calls typical and contains no code.

The pattern has three stages.

1. **Capture.** The application captures raw audio per user. This stage carries a condition: per-user raw audio capture applies only if it is supported.
2. **Recognize.** The captured audio is fed to ASR, which stands for automatic speech recognition and is the step that turns speech into text. The example names no particular ASR engine or provider.
3. **Deliver.** The results can be posted back via chat or through an external UI (user interface). This stage is optional, so a pipeline that stops after recognition still follows the pattern.

The example also states when the approach fits: "Use this pattern when you need a simple speech-to-text pipeline on top of captured session audio." The recommendation therefore covers simple pipelines whose input is audio taken from the session.

A brief outline of this kind is consistent with the Zoom plugin's stated purpose. Its README says that the plugin helps choose the right Zoom surface, shape implementations, debug failures and route into the right Zoom references, without making the user read the whole documentation tree first.